**Q: I'm scripting Claude Code setup, and I thought only `claude plugin list` could give JSON output. Do I have to parse text for installs and updates?**

That's out of date. Claude Code 2.1.268 (September 10, 2026) added `--json` to `claude plugin install`, `uninstall`, `update`, `enable` and `disable`. The same release made two other additions that help scripts. Each row of `claude plugin list --json` gained `errorDetails` and `noteDetails`, and the output of `claude auth status --json` gained `configDirectory`.

```
claude plugin list --json
claude auth status --json
```

On 2.1.268 or later, a setup script can request JSON from all five plugin-changing subcommands and read the configuration directory from the auth status output.